The Productivity plugin for Claude manages a task list written in markdown. Claude reads this list, writes to it, and executes against it. Users add tasks naturally in the course of conversation. From there, Claude tracks the status of each task, triages items that have gone stale, and syncs the tasks with external tools.